To stop a contractor's spending at the end of a project, a developer at an animation studio plans to erase the personal Claude Enterprise ceiling that was set for him, assuming that no ceiling means no allowance.

Deletion doesn't work that way. In the Spend Limits API, available to Claude Enterprise organizations only, `DELETE /v1/organizations/spend_limits/{spend_limit_id}` clears a per-user override, the cap written for one member. The member then takes whatever limit the hierarchy gives them: the default for their group, their seat tier, or the organization. Where none of those levels has a default, the member ends up unlimited.

If the aim is to hold the contractor to included usage only, an override of `"0"` expresses that. After any deletion, `GET /v1/organizations/spend_limits/effective` shows the cap now in force, with `null` meaning unlimited. Deleting requires an Enterprise Admin API key with `write:spend_limits`; the check requires `read:spend_limits`.